The 2026 State of AI Agents Report, published by Anthropic, opened with a claim about how the status of AI agents had changed. In the report's words, "Over the past several months, AI agents have moved from experimental technology to infrastructure that enterprises use in production." The report uses the term agents for software that reasons through problems, makes decisions and takes action autonomously.